Lena's team has connected Claude Code to several outside systems, each offering many tools. She worries that every tool description gets loaded up front, and she also wonders why a teammate had to confirm something before one of the connections became available.

Those connections are Model Context Protocol (MCP) servers, which give Claude access to external tools, and the project's shared ones are configured in `.mcp.json`. In interactive Claude Code sessions, the servers that load when the session begins are the ones the user has approved. That explains her teammate's confirmation step.

The tool schemas, meaning the definitions of the individual tools, follow a different schedule. They are deferred by default and load on demand via tool search. So Lena approves the servers she wants to use, they load at the start of her interactive session, and by default their schemas arrive only when needed.